Mei-Ling builds a reporting tool on the Claude Messages API (`POST /v1/messages`). An analyst asks several follow-up questions in a row, and Mei-Ling wants each request to go back to the same container. On some requests she also wants skills loaded there.

The optional `container` parameter is a container identifier for reuse across requests, and it comes in two forms. The simple form is a plain string:

```json
{"container": "YOUR_CONTAINER_ID"}
```

The object form has an optional `id`, which is the container id, and an optional `skills` array that lists the skills to load in the container:

```json
{
  "container": {
    "id": "YOUR_CONTAINER_ID",
    "skills": [{"type": "custom", "skill_id": "YOUR_SKILL_ID"}]
  }
}
```

The `skills` array holds at most 20 items, so Mei-Ling keeps her list for any single request within that number. The capitalized values are placeholders for her real IDs.